A market-research firm sorts open-ended survey answers into themes, and its cost forecast assumes that a new model will be run with the same settings as the old one. The requests have never said how deeply Claude should think.

Leaving that out means something different after the move. The `effort` parameter controls thinking depth, and a request that omits it runs at `medium` on Claude Opus 5.5 but at `high` on Claude Fable 5.2. No error flags the change, which appears only in cost, latency and results.

The developer sets `effort` explicitly on `claude-fable-5-2` requests, then repeats the effort sweep, comparing levels on the firm's own evals, and re-baselines cost and latency. System prompts, skills and other instructions written for Claude Opus 5.5 also get a review as they are carried over.